Tenants report repairs to a property-maintenance bot whose history includes appended `role: "system"` messages. Overnight turns go to Claude Sonnet 5, which doesn't accept such messages, and the developer considers purging them from the database.

Filter the outgoing Claude API request instead, and leave storage alone. In Python:

```python
outgoing = [m for m in history if m["role"] != "system"]
```

Use `outgoing` only for the model that doesn't accept these messages, and put the instructions and tools still in force into that request's top-level `system` and `tools`. When the chat moves to a model that accepts them, send the full `history` again.

The pair diff in `prefix_diff.py`, the preserved-thinking migration script that compares requests, can flag those switch pairs. When the omitted system messages are the only difference, the flag is not a finding.